**When `claude_project_id` is null in Get Cost By Dimension**

`claude_project_id`, the claude.ai Project ID available to Claude Enterprise organizations in the Claude API's beta endpoint `GET /v1/organizations/analytics/cost`, is null unless it is listed in `group_by[]`. When it is listed, it is still null for:

- usage outside a Project
- products that do not record a Project
- most usage from before Project IDs were captured
- some usage that had no Project assigned when it ran